Two cost spikes show up in the logs of a community radio scheduling assistant. One appears once, when a producer raises the reasoning level for the whole request. The other appears on every turn, because the app refreshes a "now on air" line above its instructions.

Anthropic's October 20, 2026 prompt caching test on the Claude Messages API showed both patterns, on Claude Fable 5.1, Claude Opus 5.5, Claude Sonnet 5.5, and Claude Haiku 5.5 with the 5-minute cache. After a top-level effort change, or 25 tokens appended to the system prompt, the rewrite did not repeat: the following request read the new prefix, as it did after a mid-conversation system message. A new status line at the front of the system prompt wrote everything again.

The refreshing line is the first thing to fix, by moving it to the end of the newest user turn.